How much code does a first hosted agent take? A freelance developer with limited spare hours asks this before committing to a workshop, and he also wants to know which pieces he would have to write. The Code with Claude session "Ship your first Managed Agent" gives a specific number: its incident-investigator agent, which runs on Anthropic's Managed Agents platform, is built in six functions. Those six functions cover three kinds of work. Participants define an Agent, an Environment and a Session. They stream events. They also wire up custom tools. For the freelancer, this sets the scope of the exercise in advance: six functions take him from those three definitions to a working agent that he builds and ships during the session.